**I ran `/portfolio-status` in the `litigation-legal` plugin and a matter we closed isn't showing. Is it hidden by default?**

Yes, that is the default behavior. In the `litigation-legal` plugin from anthropics/claude-for-legal, `/portfolio-status` filters closed matters out of its active rollups unless you ask for them. Adding the `--all` flag includes them:

```
/portfolio-status          # closed matters filtered out
/portfolio-status --all    # closed matters included
```

Being filtered out is different from being removed. By the plugin's convention, closed matters remain in the `matters/` folder and in the `_log.yaml` ledger, which lists all matters, closed ones among them.